**Reciprocal Rank Fusion: a worked example**

Reciprocal Rank Fusion (RRF) scores a chunk by summing `1 / (k + rank)` over each search method. The Claude Academy course on Claude with Google Cloud's Vertex AI demonstrates it with k=1 for clearer results, though 60 is typical. Vector search ranks sections 2, 7, 6, and BM25 ranks sections 6, 2, 7.

```
Section 2: 1.0/(1+1) + 1.0/(1+2) = 0.833
Section 7: 1.0/(1+2) + 1.0/(1+3) = 0.583
Section 6: 1.0/(1+3) + 1.0/(1+1) = 0.75
```

Higher scores rank first, so the final order is Section 2, Section 6, Section 7.